# Briefing for a new teammate: handling the repository token

You will be creating Claude Managed Agents sessions that mount GitHub code through a `github_repository` resource. Each such resource needs an `authorization_token`, a GitHub Personal Access Token (PAT) that has access to the repository. Four points cover how to treat it.

**Pick the permission from the job.** With a fine-grained PAT, `Contents: Read` lets the session clone and nothing more. An agent that must push changes or create pull requests needs `Contents: Read and write`.

**The agent uses the token without holding it.** When the agent runs `git pull` or `git push`, or makes a GitHub REST call against the attached repository, the request goes through a git proxy on Anthropic's side. The proxy adds the token once the request is already outside the sandbox.

**Don't look for it in the container or in responses.** The token is never put inside the container, so nothing running there can read it or send it elsewhere, and that includes scripts the agent wrote itself. API responses never return it either.

**Swap it without restarting.** A running session accepts a replacement token. In the TypeScript SDK:

```ts
await client.beta.sessions.resources.update(resourceId, {
  session_id: session.id,
  authorization_token: newToken,
});
```

Here `resourceId` is the `id` of the repository resource. It comes back when the session is created, and `resources.list()` returns it later if you did not save it.